**The `claude_session_store` table**

`claude_session_store` is the table used by `PostgresSessionStore`, the reference Postgres adapter for the `SessionStore` transcript protocol in the Claude Agent SDK for Python. It holds one row per transcript entry. The primary key is `(project_key, session_id, subpath, seq)`, and `seq`, a `bigserial`, orders the entries within each `(project_key, session_id, subpath)` key. The entry itself is stored as `jsonb`.

```sql
CREATE TABLE IF NOT EXISTS claude_session_store (
  project_key text   NOT NULL,
  session_id  text   NOT NULL,
  subpath     text   NOT NULL DEFAULT '',
  seq         bigserial,
  entry       jsonb  NOT NULL,
  mtime       bigint NOT NULL,
  PRIMARY KEY (project_key, session_id, subpath, seq)
);
CREATE INDEX IF NOT EXISTS claude_session_store_list_idx
  ON claude_session_store (project_key, session_id) WHERE subpath = '';
```